**Q: I wrote a handy skill for Claude Code on my work laptop. Do I have to copy the folder by hand to get it onto my desktop at home?**

No, not since Claude Code 2.1.359 (January 5, 2027), which added uploading a skill to your claude.ai account. Open `/skills`, pick one of your own skills or one of the project's skills, and press Ctrl+Y. The uploaded skill is then usable in claude.ai and in Claude Code on your other computers.

That release also covered later edits. When a skill that you saved to your Claude account from `/skills` has changes on your computer, Claude Code shows a notice, and Ctrl+Y updates the saved skill with one key. Run `claude --version` to confirm that your install is recent enough.